# Questions about controlling approvals in Agent SDK plan mode

**Why doesn't my `canUseTool` callback see Claude's shell commands during planning?**
In the Claude Agent SDK's `plan` mode, Claude Code can route calls to auto mode's classifier instead of that approval callback, provided auto mode is available and no allow rule approves the call. Shell commands, web fetches, web searches, and MCP tools marked read-only by their server are examples. The review is on by default.

**How do I turn the review off?**
Set `useAutoModeDuringPlan` to `false`, either in your user settings or in the `settings` option you pass to `query()`. From February 16, 2027, on Claude Code v2.1.348 or later, the review can also be off in sessions such as those on a cloud provider.

**What changes once it's off?**
Take calls that no allow rule approves. Shell commands that aren't read-only (except some critical-path removals) and `WebFetch` calls outside the preapproved documentation domains reach your callback, as they do when auto mode isn't available. With review on, the classifier approves or refuses them without the callback. Web searches and read-only MCP tool calls also reach the callback while review is off.

**Does the previous mode matter?**
It can. In sessions that change on February 16, 2027, if you enter `plan` from `dontAsk`, Claude Code can deny calls that your callback would otherwise receive.

**Can a TypeScript session go from `plan` to `bypassPermissions`?**
Yes, if you set `allowDangerouslySkipPermissions: true` when the session starts and call `setPermissionMode()` to switch. Until you switch, most file-tool edits outside protected paths keep reaching `canUseTool`. `bypassPermissions` gives Claude full system access and belongs only in controlled environments.